A marina's berth-management system is written in Java, with a small Python harness for experiments. Its agent should go on chatting with the harbormaster while a slow tide-and-traffic lookup runs. The developer knows an option exists for this and guesses that it is a true/false flag.

It is an object. In Claude Managed Agents (beta), async tools let the agent keep working and respond to messages while tool calls run. They are enabled at session creation by setting `async_tools` to `{"type": "enabled"}`. In the Python SDK, with an existing `agent` and `environment`:

```python
session = client.beta.sessions.create(
    agent=agent.id,
    environment_id=environment.id,
    async_tools={"type": "enabled"},
)
```

The Java service spells the field `asyncTools`, as PHP does, while C# and Go use `AsyncTools`. Enabling it changes how the client answers tool calls. On Amazon Bedrock, most session samples need changes.